An architecture studio's Rust service gets PDFs from two places. Older drawings live in a folder on the server, while new specification sheets are rendered by the program and exist only as bytes in a variable. To treat them alike, the developer writes the new sheets to a temporary folder and reads them back before sending them to Claude.

That detour is unnecessary with the Files API in the Anthropic Rust SDK. An `Upload`, the value describing a file to send, has one constructor for each case. `Upload::from_path` takes a file on disk, and `Upload::from_bytes` takes data already in memory along with a file name. The same `.content_type(...)` call follows either one.

```rust
use anthropic::Upload;

let archived = Upload::from_path("report.pdf").await?.content_type("application/pdf");
let fresh = Upload::from_bytes(bytes, "report.pdf").content_type("application/pdf");
```

Either value is then passed to `client.files().upload(...)`, which works without a beta header.